Restoring the original default key on a Google Cloud Storage bucket doesn't re-encrypt what was written in the meantime. Those objects remain under the other key, so that key must not be disabled. To get an Enterprise Frontier Safeguards (beta) attach to succeed after such a change, go to the folder you first used for the setup file, apply with unchanged values, and confirm that nothing in the plan gets destroyed. Then resend the Admin API attach request.